**Two IDs, one call: invalidating a worker's session token**

A `sesn_local_...` session ID and an `env_local_...` environment ID are what an administrator supplies to end the token that a worker holds for a session on self-hosted Claude Managed Agents. The token ends when the session's queue entry in the environment, called its work item, is force-stopped. Deleted sessions answer with `404`. For other sessions, confirm that `state` is `stopped`. The Python SDK method is `client.beta.environments.work.stop`:

```python
client = Anthropic()

work = client.beta.environments.work.stop(
    "sesn_local_011CZkZAtmR3yMPDzynEDxu7",
    environment_id="env_local_01595EKxaaTTGwwY3kyXdtbs",
    force=True,
)
print(work.state)
```